The Conformance Testing project (github.com/modelcontextprotocol/conformance) owns the conformance test suite for the Model Context Protocol (MCP). The MCP SDK Working Group does not author the tests, but it relies on them, because SDK tier assignments depend on conformance scores. The working group collaborates with the project to ensure that each official SDK runs the suite and publishes its results. It consumes those results and feeds back gaps that it finds in test coverage.